Enabling extended thinking can break PHP code that reads a Claude reply by index. A `ThinkingBlock` then comes first in the response, and an unchecked read like this one throws because that block is not a `TextBlock`:

```php
$text = $message->content[0]->text;
```

The cause is the shape of `$message->content` in the Anthropic PHP SDK: an array of polymorphic blocks (`TextBlock`, `ToolUseBlock`, `ThinkingBlock`) whose type must be checked before `->text` is accessed.